**Cited answers over an incident tracker that updates constantly**

*On-call bot, Claude API. Tickets change minute to minute. How should retrieved tickets reach Claude so answers are current and attributed?*

Dynamic content like this suits tool-based search results, known as Method 1. You define a custom tool, Claude calls it, and your code answers with `search_result` blocks inside the `tool_result`. This approach is meant for real-time searches and dynamic RAG (retrieval-augmented generation) applications. Set `"citations": {"enabled": true}` on every block, since citations are off by default.

Keep the response selective. Returning just the most relevant tickets, rather than every match, avoids overflowing the context.

Plan for failures too. If the tracker query breaks or comes back empty, send an appropriate message, such as `{"type": "text", "text": "No results found."}`, as the tool's content.